**What the Financial Modeling Suite skill provides**

The Financial Modeling Suite, an example custom skill in the Claude Cookbook notebook "Building custom Skills for Claude" (October 15, 2025), gives Claude four financial capabilities:

- **DCF valuation** builds complete discounted cash flow models.
- **Sensitivity analysis** tests how variables affect a valuation.
- **Monte Carlo simulation** models risk with probability distributions.
- **Scenario planning** covers best, base and worst cases.

It is a custom skill, so the developer uploads it. It is separate from Anthropic's pre-built skills for Excel, PowerPoint and PDF.